# Worked example: from a cron expression to upcoming run times in a Managed Agents deployment

An operations team wants orders compiled into a report each weekday morning. With the Claude API's Managed Agents beta, they include this object in the body of `POST /v1/deployments`:

```json
"schedule": {
  "type": "cron",
  "expression": "0 9 * * 1-5",
  "timezone": "America/Los_Angeles"
}
```

Three values define the recurrence. The type is `cron`, the `expression` says when to fire, and `timezone` is an IANA identifier. The sample 200 response repeats all three and appends two computed fields:

```json
"schedule": {
  "expression": "0 9 * * 1-5",
  "timezone": "America/Los_Angeles",
  "type": "cron",
  "last_run_at": "2026-03-16T16:00:09Z",
  "upcoming_runs_at": ["2026-03-17T16:00:00Z", "2026-03-18T16:00:00Z"]
}
```

The trailing `Z` marks these timestamps as UTC, so 9:00 in Los Angeles on those dates appears as 16:00. The `upcoming_runs_at` array lists up to 5 occurrences. Each fire is offset by a small per-schedule jitter, so a run starts at or shortly after its listed time. The `last_run_at` value records when the latest scheduled run actually started, and manual runs leave it unchanged.

A list of upcoming runs does not prove that they will happen, since paused deployments show it too. The team confirms the state from other fields. In the sample, `status` is `"active"`, while `paused_reason` and `archived_at` are both `null`. The same response shows `"async_tools": {"type": "disabled"}`, `"metadata": {}` and `"resources": []`.